Dmitri, a platform engineer, wants a job runner to authenticate Claude Code with the runner's own identity token. He exported a rule ID, but Claude Code keeps using the claude.ai login on the machine.

He is configuring Workload Identity Federation (WIF), and one variable isn't enough. Claude Code treats federation variables as a credential source only when `ANTHROPIC_FEDERATION_RULE_ID` and `ANTHROPIC_ORGANIZATION_ID` are both set. Once they are, they rank above a claude.ai login. Claude Code also reads further WIF variables, such as `ANTHROPIC_IDENTITY_TOKEN_FILE`, to exchange the identity token.

```bash
export ANTHROPIC_FEDERATION_RULE_ID=your-rule-id
export ANTHROPIC_ORGANIZATION_ID=your-organization-id
export ANTHROPIC_IDENTITY_TOKEN_FILE=/path/to/token
```

A profile named in `ANTHROPIC_PROFILE` is checked before these variables, and a Console API key saved by `/login` outranks them. Bare mode, Claude Desktop and cloud sessions don't read them.